"Log out" in Claude's Active sessions list terminates a session remotely. The steps are:

1. Under Settings > Account, find the session in Active sessions.
2. Click the three-dot menu (⋮) next to it.
3. Select "Log out."
4. Confirm in the modal that appears.

The device is then logged out of the Claude account. It is not logged out of Claude Code.